Community Funding NZ's data on New Zealand community grant funders is, according to All Too Human's listing in the Claude marketplace, kept fresh by the company's own crawler and reviewed by All Too Human. The listing adds a warning: deadlines and criteria can change, so applicants should always confirm on the funder's own website before applying.